The person who owns a comment decision can hear about a new notice of proposed rulemaking (NPRM) by Slack DM the first time it is detected. In the regulatory-legal plugin of Anthropic's claude-for-legal repository, this happens only if the Slack MCP is configured and `owner_slack` has been set. The reg-feed-watcher skill is what populates the newly detected NPRM, and the notification rule itself is defined in the `comments` skill.